**Briefing: what Tavily's marketplace listing claims**

*Subject.* Tavily appears in the Claude marketplace as a connector that gives Claude access to the web in real time. The line under its name reads "Connect your AI agents to the web."

*Scope.* According to the listing, a single API covers three kinds of work: search, extraction, and research.

*Intended standard.* The listing says Tavily is "Built for the accuracy, speed, and security production agents require." Three qualities are named in that sentence, and the audience it points to is agents running in production.

*Stated uses.* Two uses concern the content that Claude works with. The first is grounding answers in live data. The second is optimizing token usage, which the listing attributes to extracting relevant content.

*Security.* The listing says that users can ship with security built in, and it names two features. One is PII redaction, where PII stands for personally identifiable information. The other is prompt injection protection.

*How to read these points.* The descriptions of accuracy, speed, token usage and security above are all statements made in Tavily's Claude marketplace listing, found at claude.com/marketplace/plugins/tavily-connector. Anyone repeating them should attribute them to that listing. Security is the one theme it raises twice: once as a quality that production agents require, and again with the two named protections.